**Scaling a click without altering the message history**

Changing `input.coordinate` in place is a mistake in an Anthropic TypeScript SDK desktop driver, since those arrays are shared with the message history; build a fresh array for the scaled point. Scaling from screenshot to display pixels is the driver's task, as are converting `cursor_position` back the other way and holding one capture size throughout the session. These rules follow from the coordinate system of the beta computer toolset, `computer_toolset_20260801`: full-screenshot pixels, never display pixels or those of a `zoom` image.